Kenji's bicycle shop runs its agent on an older model, and he sees the conversation served from cache for a while, then missed whenever the cart or page changes. He wonders whether something is misconfigured.

This follows from how Anthropic's commerce-agents reference agents handle a model before 5.5. There, the per-request context text (the cart, page, time and similar) is not appended to the conversation as a message. It is sent as a second system block, placed behind the cache mark on the static system block. The static block keeps its mark, but the conversation is a cache read only until that context text changes.

So Kenji's pattern is expected on such a model. The "Earlier models" part of `docs/deployment.md` in the repository lists the other differences he should check.